**There's a private Teams channel I was never added to. Could Claude pull its discussions for me, since it's connected to our company's Microsoft 365?**

It can't. Claude's Microsoft 365 connector works within your own permissions, so it reaches only data you can already see in Microsoft 365. A private Teams channel you aren't a member of is out of reach for Claude, just as it is for you. SharePoint follows the same rule: without access to a site, Claude can't get at that site's content. Connecting doesn't give Claude wider visibility into the organization than your account has. For private channels where you are a member, Claude can search them. Teams and SharePoint both require a work or school account.